**Q: I'm scripting an uptime report from a Datadog SLO. The history call wants its time window in Unix seconds, not milliseconds, correct?**

Correct. `GET /api/v1/slo/{id}/history` returns the SLO's uptime over a window, and its `from_ts` and `to_ts` params are in Unix seconds. It also accepts `target` and `apply_correction`.

The datadog-api skill in Anthropic's claude-tag-plugins repository lists two related calls that a report may need. `GET /api/v1/slo/{id}/corrections` returns the SLO's status corrections. `GET /api/v1/slo/search` is a faceted search that takes `query`, `page[size]` and `page[number]`. Those last two names contain brackets, and bracketed params need `curl -g`.